The `defaultModel` key sets the default model in Claude Desktop on third-party (3P), version 20.24353.0 or later, for deployments that leave `inferenceModels` unset. Changing its value can have a one-time side effect: users' earlier choices of model can be replaced once. The key's reach is also limited. It doesn't apply to the Claude add-in for Microsoft 365, and it doesn't apply to Claude Code run in a terminal.